**Q: How often does the Claude Desktop status line refresh? I updated my data file five minutes ago and expected it to poll.**

It doesn't poll, because there is no timer. Claude Desktop on third-party (3P) runs the status line program, which prints your organization's line of text above the message box, at five moments:

* A session opens.
* Claude finishes a turn.
* A turn's result arrives.
* The user picks another model.
* The app regains focus.

New data shows the next time one of these happens. If your scheduled job rewrites a budget file while the user sits idle in an open session, the old text stays on screen until then. To check a change while testing, switch to another app and back so that Claude Desktop regains focus and runs the program again.